The `session.status_idle` event in Claude Managed Agents signals that a session has gone idle, and its `stop_reason` field elaborates on why it stopped and what kind of further action the user has to take. In the example value below, the type is `requires_action` and `event_ids` lists one event ID, `sevt_123`.

```json
"stop_reason": {
  "event_ids": ["sevt_123"],
  "type": "requires_action"
}
```